The query string of a connector's address plays no part when Claude matches that address to a Connectors Directory listing. This affects developers who test embedded sites, the websites that an MCP App loads in an `<iframe>`. Adding a query string doesn't separate a new build of a listed connector from its listing. To test such a build, the developer should serve it at its own address.